The Ownership Snapshot is a compact, data-dependent block in S&P Global's IB/M&A tear sheet, defined by the tear-sheet skill in anthropics/financial-services. It lists the top 3-5 institutional holders by ownership percentage, if available, and gives insider ownership as an aggregate percentage. For a company backed by private equity (PE), it names the sponsor, the acquisition year and the ownership stake. When the tools return no ownership data, the block is omitted entirely and no placeholders are shown.